In the configuration of a home-renovation estimator, the string `claude-fable-5-1` appears twice. The first names the model that builds the quote, and the second names a model that it turns to for guidance on tricky jobs. A contractor's developer updates the first to `claude-fable-5-2` and wonders whether the second can stay.

It can't. This setup is the advisor tool, in which the working model is the executor and the consulted model is the advisor. Once the executor is Claude Fable 5.2, the advisor's `model` has to be `claude-fable-5-2` or `claude-mythos-5-2`. Claude Fable 5.1 no longer qualifies, and this requirement counts as a breaking change.

Both strings should change together. Claude Mythos 5.2 is limited to organizations verified through Anthropic's verification programs, so an organization without that verification sets the advisor to `claude-fable-5-2`.